Picking a model for an agent whose session you plan to follow live means choosing from the following IDs. In the 5.x versions, the options are `claude-fable-5-2`, `claude-mythos-5-2`, `claude-fable-5-1`, `claude-mythos-5-1`, `claude-fable-5`, `claude-mythos-5`, `claude-opus-5-6`, `claude-opus-5-5`, `claude-opus-5`, `claude-sonnet-5-6`, `claude-sonnet-5-5`, `claude-sonnet-5` and `claude-haiku-5-5`. Among 4.x versions, `claude-opus-4-8`, `claude-opus-4-7`, `claude-opus-4-6`, `claude-sonnet-4-6`, `claude-opus-4-5-20251101` and `claude-haiku-4-5-20251001` qualify. `claude-mythos-preview` completes the set. All of them work with the Claude Managed Agents session event stream, a beta feature.